**The batch tool is optional**

The batch tool, a meta-tool that wraps several invocations of other tools into one call, is an optional pattern for the Claude API. The Claude Cookbook recipe that described it (published March 5, 2025) advised that it is unnecessary if the model already returns every needed call in one turn. In that recipe's recorded run, `claude-sonnet-5-5` requested both `get_weather` and `get_time` in a single turn with no batch tool present, which is the situation where the pattern can be skipped.